Kwame, a freelance web developer, has never touched any reasoning setting in Claude Code. Moving from Opus 4.7 to Opus 5.5, he wants to know what each model starts at when left alone.

Each model has a default effort level, the setting that controls how much it reasons. Claude Code uses it when no environment variable, in-session choice, `--effort` flag or setting supplies a level:

* `medium`: Fable 5.2, Opus 5.5 and later, Sonnet 5.5 and later, and Haiku 5.5
* `xhigh`: Opus 4.7
* `high`: other models that support effort, such as Opus 4.6 and Sonnet 4.6

Kwame's move therefore takes him from `xhigh` to `medium`. One exception applies inside organizations: if the organization sets a default effort level for its organization default model, that level is the default whenever you run that model.